**Where reply tool code goes in a Claude Code channel server file**

Adding a reply tool to a Claude Code channel (research preview; an MCP server that pushes events into a session) means editing two places in the TypeScript file. Between creating the `Server` and connecting it with `mcp.connect()`, the server registers one handler that lists its tools and another that runs them. At the top of the file it imports the schemas that these handlers are registered with, `ListToolsRequestSchema` and `CallToolRequestSchema`, from `@modelcontextprotocol/sdk/types.js`.

```ts
import { StdioServerTransport } from '@modelcontextprotocol/sdk/server/stdio.js'
import { ListToolsRequestSchema, CallToolRequestSchema } from '@modelcontextprotocol/sdk/types.js'

// 1. const mcp = new Server(...)
// 2. mcp.setRequestHandler(ListToolsRequestSchema, ...)
// 3. mcp.setRequestHandler(CallToolRequestSchema, ...)
await mcp.connect(new StdioServerTransport())
```